**What can go wrong when an MCP client polls slowly**

A client whose scheduler cannot run as often as the server suggests is still allowed to poll for MCP events at its own slower pace. The one hazard is waiting so long that the saved cursor ages out of the upstream's retention window, so events are skipped and the response carries `truncated: true`. SEP-3415 (MCP Events extension, Final, created 2026-10-05) permits the slower pace because the server keeps no state for polls and the `nextPollMs` value from `events/poll` is only advisory.